**Q: I've always pasted the repo's `AGENTS.md` into the system prompt. Lots of people can edit that file, though. Is that still the right place on the Claude API?**

Start by asking whether your user would expect Claude to trust the file. For an `AGENTS.md` or `CLAUDE.md` that others can edit, or for stored memory, the answer may be no. In that case the text should reach Claude only inside a `tool_result` block, and that includes the very first version you load. The concern is indirect prompt injection, where instructions arrive through content someone else wrote.

Keep such text out of `role: "system"` messages and out of the text of user messages. For new conversations, keep it out of the top-level `system` prompt as well.